**Why a local project appears in a user's Claude account**

A Claude Enterprise user may notice that a project from Claude Desktop, even one migrated from a cloud provider, now has its name, description, and instructions in their Claude account. Only such details are transferred, and the project's folders, files, and sessions remain on the computer. Scheduled tasks in the Claude tab may likewise be moved to the cloud by Claude Desktop. The project move takes place when **Chat and Cowork unified** is on for that user.